A member's command-line tool receives the agency's rules for commands, hooks, plugins, and versions once that member has signed in to Claude for Government. Code sessions inside Claude Desktop can receive them too, provided the app is version 2.9939.2 or later. An administrator who cannot see these controls in the admin portal may belong to an agency that has not yet been given access during early access. Once access exists, they show on the **Config** page under **Claude Code**.